Section 10.1.3, Confidentiality and Privacy, of the FDA protocol template in Anthropic's clinical-trial-protocol skill suggests that authors describe whether identifiers will be attached to data or samples, or whether the data will be coded or unlinked. If data are unlinked or coded and additional information such as age, ethnicity, sex or diagnosis is available, the template suggests discussing whether that information might make specific individuals or families identifiable.